**The same site works one way and fails another**

Hannah, an IT administrator, added `example.com` to a Slack channel's allowed domains. A command Claude ran reached the site:

```bash
curl https://example.com
```

Later Claude tried to open a page there without a command and reported that it couldn't.

In an Anthropic-hosted Claude Tag environment, Claude can open a page in two ways, and different rules govern each. When a sandbox command such as `curl` sends a request through Agent Proxy, the network boundary around the sandbox, the Agent Proxy rules apply, and those include her domain entry. Pages that Claude opens with its built-in fetch tool follow only the environment's network access setting. Domain entries, blocked domains, and connectors don't apply to them.

To let the fetch tool open the page, Hannah gives the channel an environment whose network access setting allows the host.